**Prefix check in brief**

"Prefix check" is the name of a test the Claude API applies whenever a request returns thinking blocks to a model with preserved thinking, such as Claude Sonnet 5.5. For each returned block, the test compares the block's prefix. That prefix has three parts: the `system` prompt, the `tools`, and all the messages that preceded the block. Those parts are compared because the reasoning in a thinking block is about exactly that content and nothing else.